Before the financial services plugins show up for installation in Cowork, their GitHub repository has to be added as a marketplace. In the Claude Desktop app, the user picks the Cowork tab from the mode selector, opens "Customize" in the left sidebar, and continues to "Browse plugins". Under "Personal", clicking the "+" button offers the option that accepts the URL `https://github.com/anthropics/financial-services`. That option is labeled "Add marketplace from GitHub".